Ticket sales for a community theatre run on a PHP site, while a small Go daemon produces the nightly seat reports. The volunteer who maintains both wants Claude to run reporting commands from either program, but every example she has seen passes a bare JSON object.

That plain object, `{"type": "bash_20250124", "name": "bash"}`, is how Python, TypeScript, Ruby and cURL declare the Claude API bash tool. Her two languages have their own typed forms. The Go SDK declares it like this:

```go
anthropic.ToolUnionParam{OfBashTool20250124: &anthropic.ToolBash20250124Param{}}
```

The PHP SDK declares it like this:

```php
tools: [new \Anthropic\Messages\ToolBash20250124()]
```

Neither takes an input schema, since the bash tool is Anthropic-defined and its schema is built into the model. Her programs still execute the commands themselves and return each outcome as a `tool_result`, treating every command as untrusted model output to be run in a container, VM or restricted user account.